**Onboarding letter: what our Foundry setup cannot do**

Welcome to the team. We reach Claude through Microsoft Foundry, which supports most Claude features. A few are missing under both hosting options, Hosted on Azure and Hosted on Anthropic, so redeploying will not bring them back.

Six whole products or tools are absent: the Message Batches API, the Models API, the Admin API, the Compliance API, Claude Managed Agents, and the Advisor tool. Please don't design around any of them for a Foundry endpoint. For a feature outside this list, open its page and read the **Availability** section, which shows whether Foundry supports it and with which hosting option.

Three other gaps have a stated alternative:

- **Fallback.** Foundry does not support the `fallbacks` parameter, which is the server-side form. Our application code uses the client-side fallback pattern.
- **Signing in with Claude.** This is not offered through Foundry. An app for it gets created in an organization on the first-party Claude API.
- **User profiles.** The `/v1/user_profiles` endpoints are unsupported on Foundry, and profiles are created on the Claude API.

Your first ticket is a model upgrade. Claude Code can migrate the project's code to a newer model if you give it this prompt:

```text
/claude-api migrate this project to the latest Claude Opus model
```

When you review the result, check it against the lists above, and confirm that every `model` value is the name of a deployment that exists in our Foundry resource.